**Q: How do I stop my Claude customer support chatbot from making things up or contradicting company policy?**

Two guardrails address accuracy. The first targets hallucination: put fact-checking mechanisms in place and use citations, so that responses are grounded in the information you provided. A cookbook on citations is available at https://platform.claude.com/cookbook/misc-using-citations.

The second is cross-checking. Verify that what the agent tells customers lines up with your company's policies and with known facts. This speaks to the other half of your question: grounding ties an answer to supplied information, while the cross-check confirms that the answer agrees with what your company holds to be true. Both steps add to Claude's inherent resilience to inappropriate responses.